"Do I always have to fill in the passcode?" asks a QA tester at a training-simulation company. She is writing test cases for an Unreal application that connects to Zoom meetings and has to mark each setting as mandatory or not.

According to the Unreal Meeting SDK environment variables reference in the partner-built Zoom plugin (GitHub repository anthropics/knowledge-work-plugins), the meeting passcode goes in `ZOOM_MEETING_PASSWORD`, and its requirement is "Conditional". That sets it apart from `ZOOM_SDK_KEY`, `ZOOM_SDK_SECRET` and `ZOOM_ROLE`, which are each marked "Yes".

When she does need the value, it comes from one of two places: the Zoom invite details or the Meetings API. Her test plan therefore records the passcode as conditionally required and points testers to those two locations for finding it.